Late one night, frustrated by a failing workflow, a hobbyist developer wrote a crude remark in an issue on anthropics/claude-code-action. By morning he regretted it and wondered what response to expect if the project's leaders took it up.

His case resembles Correction, level 1 of the four levels of consequences in the Code of Conduct for Anthropic's Claude Code Action. Correction applies to the use of inappropriate language or other behavior deemed unprofessional or unwelcome in the community. Its consequence is a written warning from community leaders, delivered privately. The warning provides clarity about the nature of the violation and explains why the behavior was inappropriate. One public element is possible, since the code says, "A public apology may be requested." Community leaders are the ones who determine the consequence.